**I remember reading that Anthropic assigns each product type a fixed promptable or non-promptable label. Is that how it works?**

No. On Claude Platform, the promptable or non-promptable classification of an offering (the product you build on Claude) follows from what your end customers can do with it. Anthropic publishes examples such as coding assistants, travel search, and fraud checks, but each one describes a typical version of that product, classified with the test set out in "Promptable and non-promptable offerings." Your version might behave differently from the typical one. If it does, the example's label doesn't carry over, and you classify your offering by its own behavior. A shopping assistant, for instance, can land on either side depending on what it returns.